Deployment decisions for Claude Fable 5.1 and for Claude Mythos 5.1 are written down in the same place as their safety evaluations. An engineer preparing a briefing on either model, who wants to cite what was decided about deploying it as well as how its safety was evaluated, needs one document for both topics. That document is the models' joint system card, https://www.anthropic.com/claude-fable-5-1-mythos-5-1-system-card, on Anthropic's main website.